**Review checklist from the commerce-ui-tools skill**

commerce-ui-tools is a skill in commerce-builder, the Claude Code plugin in the GitHub repository anthropics/commerce-agents. It loads for work on building or reviewing the path from a commerce agent's output to a frontend, and it covers the reference presentation-tool contract: enrichment on the server, suggestion chips, the event stream, progressive rendering, both roles' built-in components, and how to add a vertical component. A reviewer can test an agent against the reference with questions like these.

- **Where do the composition rules live?** The reference keeps them as static prompt material: which component ends a turn, text carries the reasoning, cards carry the data.
- **Where does the model learn when to use a component?** That line is the component's tool description.
- **Are chips cleaned?** The reference runs `sanitize_suggestion_chips` (in `commerce_common/fencing.py`) on `PresentSuggestionsPayload`. Invisible and control characters are taken out, whitespace is collapsed, empties are dropped, and the limits are 80 characters per chip and four chips.
- **What if every chip is removed?** The payload fails.
- **Is progressive rendering wired fully?** For a spec with an `enrich_partial` hook, the request marks the tool `eager_input_streaming`, the orchestrator parses the buffer with `parse_partial_json`, leaving out an unfinished string and its key, and a `ui_partial` event follows each change of `partial_signature`, or each visible change when `eager_partial_frames` is on the config.
- **Does the final component replace the partial one?** The closing `ui` event shares the partial's `stream_id` and takes its place.
- **How is malformed streaming input handled?** Text that is not JSON goes back to the model as an error result, and the round goes on.